A tabletop-game companion agent rereads the same rulebook throughout a play session. Its developer wants to show a publisher, in dollars, what reusing that text saves on Claude Managed Agents with Claude Opus 5.6.

Prompt caching is the feature, and input tokens served from the cache are cache reads. Claude Opus 5.6 prices them at 0.05 times its $4 per million base input rate. That multiplier is specific to the model, and other models price cache reads differently.

Take a 1-hour session with 50,000 input and 15,000 output tokens, where 40,000 inputs are cache reads:

| Item | Cost (USD) |
| --- | --- |
| 10,000 uncached input tokens | $0.04 |
| 40,000 × $4 × 0.05 / 1,000,000 | $0.008 |
| 15,000 output tokens | $0.30 |
| Session runtime | $0.08 |
| Total | $0.428 |

Without caching, the same session costs $0.58 USD.